**Q: We don't run MDM, so I take it there's no way to control the Claude desktop app across our organization?**

There is, if you're on the Enterprise plan. Owners can control several parts of the Claude desktop app from Organization settings without a device management (MDM) tool. They can control auto-updates, workspace folders, local MCP servers, and desktop extensions, and they can block other accounts.

MDM is a separate route. A device policy set through an MDM tool applies to managed computers, where it limits which folders can be connected, disables user-added local MCP servers and extensions, can require sign-in to your organization, and can turn off computer use.